The `setup-zoom-websockets` skill in the partner-built Zoom plugin for Claude flags a single connection limit as important. A subscription here is the event subscription created in a Zoom app with WebSockets selected as the method type. According to the skill, only one WebSocket connection can be open per subscription at a time. When a client opens a new connection for that subscription, the existing connection is closed.